# Architecture record: a shared tool factory for Claude API calls from Java

**Context.** Several services register the same Claude tools through the Anthropic Java SDK. One factory class should assemble them.

**Constraint.** The SDK separates features by status. A beta feature is called through `client.beta().messages()` and a non-beta feature through `client.messages()`. Of the tool features under consideration, the MCP connector is beta. The memory tool, tool search, web search, strict tool use and programmatic tool calling are non-beta.

**Decision.** The factory covers non-beta tools, and MCP code lives in a separate class that uses the beta client. The factory's first three tool classes share one package:

```java
import com.anthropic.models.messages.MemoryTool20250818;
import com.anthropic.models.messages.ToolSearchToolRegex20251119;
import com.anthropic.models.messages.WebSearchTool20260318;
```

The memory method takes no parameters, because the tool is added with a bare builder: `.addTool(MemoryTool20250818.builder().build())`.

The web search method takes the model and the platform as arguments and follows this rule:

| Situation | Class |
|---|---|
| Model older than Claude 4.6 | `WebSearchTool20250305` |
| Vertex | `WebSearchTool20250305` |
| Foundry deployment hosted on Azure | `WebSearchTool20250305` |
| Otherwise, Claude 4.6 and later, including Fable and Mythos | `WebSearchTool20260318` |

**Consequences.** Callers that receive `WebSearchTool20260318` get the variant with dynamic filtering. The factory imports `MessageCreateParams` from `com.anthropic.models.messages`, while the MCP class imports the class of the same name from `com.anthropic.models.beta.messages`.